**Q: I'm new to Managed Agents. In the Sentry autofix example from Anthropic's claude-quickstarts repo, what can the agent use, and what does it do with a bug?**

The quickstart's issue-fixer agent runs on an Opus model. To work on the code it has the bash, read, edit and grep tools. Through the Sentry MCP server it also has `get_sentry_resource`, the `search_*` tools and `analyze_issue_with_seer`. Seer is the Sentry feature that produces a root cause analysis of an issue. The agent first reads the issue and Seer's analysis. It then reproduces the bug, fixes it, and pushes the change to a branch named `autofix/<short-id>`, where the short ID is Sentry's identifier for the issue, so `SHOP-1A` gives `autofix/SHOP-1A`.